**`bot_notification` and task creation in task-manager-sample**

`bot_notification` is the event in which Zoom's task-manager-sample for Team Chat performs the create step of its CRUD (create, read, update, delete) pattern. The handler checks whether the command text `cmd` starts with `create task`. If it does, the bot parses the command, stores the task in the database and replies with a task-created message. The Zoom plugin's Team Chat samples reference shows the code:

```javascript
case 'bot_notification': {
  if (cmd.startsWith('create task')) {
    const taskData = parseTaskCommand(cmd);
    const task = await db.createTask(taskData);
    await sendTaskCreatedMessage(toJid, accountId, task);
  }
}
```